**Visible status notes, hidden reasoning: which feature fits**

Displaying a line like "Checking whether session.py refreshes them." ahead of a tool call, while Claude's reasoning stays off the screen, is the job of progress updates on Claude Platform. The beta covers Claude Fable 5.2, 5.1 and 5, Claude Mythos 5.2 and 5.1, Claude Opus 5.6 and 5.5, and Claude Sonnet 5.6 and 5.5. Use `display: "updates"` together with the `thinking-display-updates-2026-08-18` beta. On Claude Sonnet 5.5, `type: "between_tools"` works with no beta and returns no reasoning blocks. Avoid `display: "summarized"` for this purpose, since nothing there distinguishes an update from reasoning.